**Q: Is Claude limited to a fixed catalog of Anthropic plugins, or do I have to build every integration myself?**

Neither limit applies. Tool use on Claude Platform, which also goes by the name function calling, is the feature that connects Claude to external tools and APIs, and the callable functions have two origins. You can define functions yourself, such as a `get_weather` lookup described with an `input_schema`. Anthropic also provides tools, for example `web_search` and `code_execution`.

Whichever origin a tool has, Claude determines when to call it from the user's request and the tool's description, then returns a structured call. That call is run either by your application (a client tool) or by Anthropic (a server tool).